With filtering finished, a biotech data scientist has one object holding RNA counts, protein counts and a column recording each cell's batch. He needs to tell the model where each of these pieces lives before building it.

For totalVI, the scvi-tools model for CITE-seq data (RNA plus surface proteins), that registration happens through `scvi.model.TOTALVI.setup_anndata`. The reference in the scvi-tools skill of Anthropic's Bio-Research plugin calls it this way:

```python
scvi.model.TOTALVI.setup_anndata(
    adata,
    layer="counts",
    protein_expression_obsm_key="protein_expression",
    batch_key="batch"  # Optional
)
```

The `layer` argument points to the raw RNA counts saved in `adata.layers["counts"]`, and `protein_expression_obsm_key` names the entry in `adata.obsm` that holds the protein matrix. The `batch_key` argument is optional; since his data has a `batch` column, he includes it. The model is created after this call.